Advisor output in the Claude API's beta advisor tool is typically 400 to 700 text tokens, or 1,400 to 1,800 tokens in total once thinking is included. The advisor is the higher-intelligence model that an executor model consults for a plan or course correction. It does not write your full final output. The executor generates that at its lower rate, and this division of work is where the cost savings originate.